Running in the cloud does not give a session access to your machine on its own. If a task involves local files or your computer, or has Claude driving Chrome from a different surface, Claude Desktop still has to be open and connected. Reading the current browser tab is the simpler case, and the Claude in Chrome side panel handles it without any additional setup.